# `"drop_block"` is not a permanent default

`"drop_block"`, set on `thinking.block_binding.prefix_mismatch_behavior` with the beta header `thinking-binding-controls-2026-08-01`, makes the Claude API drop thinking blocks whose earlier content changed. It has two proper uses on preserved-thinking models like `claude-fable-5-1`: carrying existing conversations while the change they hold is being fixed, and planned drops, for instance after a summary you wrote yourself. Leaving it on to conceal a change your code continues to make is a misuse. With a change on every turn, each turn loses the thinking from earlier turns and the added cost comes back each time.